`container`, the Claude Messages API parameter for Agent Skills, applies three rules. Every Skill entry must have `type` and `skill_id`. An entry may add `version`, which pins a specific version. A single request holds no more than 20 Skills. Agent Skills are folders of instructions, scripts, and resources, and they also need the code execution tool in `tools`. This Python argument shows one entry pinned to a dated version and one with only the required fields:

```python
container={
    "skills": [
        {"type": "anthropic", "skill_id": "pptx", "version": "20251013"},
        {"type": "anthropic", "skill_id": "pdf"},
    ]
}
```